Lenses in the Claude Security plugin for Claude Code mean different things for its two kinds of agents. A researcher's lens is a vulnerability category: either one category, or every category that the researcher's group kept. A verification panel voter's lens is reachability, impact or defenses. The plugin's report spec says never to present the panel's three lenses as though they were the researchers'.